**Repository too large to validate** is the error that stops Claude plugin directory validation when a size limit is exceeded. The repository must be under 50 MiB as GitHub archives it, under 256 MiB unpacked, and have fewer than 10,000 files and folders. Every file in the plugin folder, the folder containing `.claude-plugin/plugin.json`, must be under 5 MiB. Separate, tighter file limits also apply to the plugin folder, and those hold a version for an Anthropic reviewer.